**Q: Compaction keeps dropping details my agent needs later. How do I lose less?**

Replacing history with a summary always costs some information, but the Claude Cookbook (November 2025) names three mitigations:

1. Write a custom summary prompt that lists the critical information to preserve.
2. Set a higher threshold for tasks that need extensive historical context.
3. Make tasks modular, so each phase builds on summaries instead of raw details.

With `tool_runner` in the Anthropic Python SDK, the first two are keys of `compaction_control`:

```python
compaction_control={
    "enabled": True,
    "context_token_threshold": 150000,
    "summary_prompt": "Preserve each ticket's ID, category, priority, team and outcome. Wrap in <summary></summary> tags.",
}
```

The default threshold is 100k tokens. High thresholds (100k to 150k) keep more raw detail, with higher per-call costs and fewer compactions.